The `thinking-display-titles-2026-12-01` beta header is associated with thinking titles on the Claude Messages API. Thinking titles aren't HIPAA eligible, so a request from a HIPAA-enabled organization that sends this header returns a 400 error. This exclusion is separate from turning off thinking, the option of getting an answer with no reasoning first through `thinking.type`, which is HIPAA eligible.